**Is "Dismiss session" just hiding it from my own view?**

*I treat it like archiving an email: gone for me, still there for teammates, and never coming back. Self-hosted Claude Managed Agents, risk detection results.*

Two parts of that picture are wrong. **Dismiss session** removes the session's flag for everyone in the workspace, so your teammates lose it as well. The flag can also return, because a later review can flag the same session again. What you can't do is reverse the action yourself, since a dismissal can't be undone. Only the `admin` role can dismiss a session. A dismissed session isn't emailed and doesn't count toward automatic pause.